An hour before a client call, a solo advisor finds that one of her connected systems isn't responding. She worries she will get questions and no document.

The estate-and-tax-brief skill in Anthropic's Claude for Financial Advisors plugin tells Claude to write the brief to a markdown file first, whether or not every system was reachable. Any part whose data was missing carries a placeholder sentence and a pending marker. Questions about the gaps, such as a manual summary of the last meeting or a document to upload, come in chat after the file exists.

Three blocking questions do hold the file, and each is asked as soon as it arises: an unconfirmed household identity, a book-of-record question (which system is authoritative) that an overlapping read is waiting on, or two systems contradicting each other about present-day titling or beneficiary fact.